**Saying what you want helps some calls and not others**

Spelling out the goal of a task can turn a denial into an allowed call in Claude Managed Agents, provided the words are posted in a `user.message` event or in the description of a `user.define_outcome` event. It makes no difference whether you wrote them or passed them along from an end user. This is no guarantee, since certain calls remain high-risk in the server's evaluation regardless of stated intent. The mechanism belongs to the `auto` permission policy, which has the server assess each call.